A case with no scorable output gives the grader nothing to judge about a Claude-powered app. When a run ended early on a rate limit, a timeout, failed authentication or a bad environment setup, that case is excluded from the eval's denominator until the harness is repaired, and repairing it is the work to do in place of another content round. The `/claude-api hillclimb` workflow, when it sorts the failures of a stalled loop by root cause, names this group harness / infra.